### Shell commands, subagents and scheduled tasks after VM reclamation

Shell commands, subagents and session-scoped scheduled tasks are not restored when you reopen a Claude Code cloud session whose VM was reclaimed in an Anthropic-hosted environment.

- **Shell commands**: Claude Code informs Claude which ones stopped, so ask Claude to rerun those you still need.
- **Subagents**: Claude learns which stopped and which can be resumed instead of started over. Ask it to continue their work.
- **Session-scoped scheduled tasks**: ask Claude to schedule them again, or rerun your earlier `/loop` command.